# Questions and Answers: Clearing Stale Branches in Claude Code

**Which tool removes stale local branches?**
The `/clean_gone` slash command does. It belongs to Anthropic's Commit Commands Plugin, and it targets local branches that have already been deleted from the remote repository.

**How do I get the command?**
The plugin's README states that the plugin is included in the Claude Code repository and that the commands are automatically available when you use Claude Code. You run it like this:

```bash
/clean_gone
```

**How does it choose what to delete?**
It lists all local branches and looks for the [gone] status. A branch must be deleted from the remote to show as [gone]. Every branch with that mark is deleted.

**What happens if one of those branches has a worktree?**
The command handles worktree branches as well as regular ones. Worktrees associated with [gone] branches are removed first, and the branches are deleted after that.

**Will I see what changed?**
Yes. Claude gives feedback on what was removed, and it also reports when no cleanup was needed.

**Is it safe?**
The README calls it safe to run, on the grounds that the only branches it removes are ones already deleted remotely.

**When is it worth running?**
The README suggests running it periodically to keep the branch list clean. It is described as especially useful after multiple pull requests have been merged. The README also lists three times to use it: after merging and deleting remote branches, when stale branches clutter the local list, and during regular repository maintenance.